**Callback-style streaming from Claude in Java**

Some Java services would rather register a callback for each response chunk than iterate over a stream themselves. The Anthropic Java SDK supports that style on its asynchronous client: start the Claude API request with `createStreaming`, then attach a lambda through `subscribe()`. The object on which you subscribe is an `AsyncStreamResponse` from the `com.anthropic.core.http` package. A synchronous client returns `StreamResponse` from the same method instead.

```java
AnthropicClientAsync client = AnthropicOkHttpClientAsync.fromEnv();

// params is a MessageCreateParams
client.messages().createStreaming(params).subscribe(chunk -> {
    IO.println(chunk);
});
```